**Onboarding memo: five things to know before your first sandbox request**

Welcome to the team. Our product calls Claude through the Messages API and uses the code execution tool, which gives Claude a sandboxed container for Bash commands and file work. These are the points newcomers ask about most.

**Where it runs.** The tool is offered on the Claude API, Claude Platform on AWS, Claude Models on Google Cloud (Anthropic managed) and Microsoft Foundry (hosted on Anthropic). On those platforms, every model can use it through the Messages API.

**Which version string to write.** You have three current choices: `code_execution_20250825`, `code_execution_20260120` and `code_execution_20260521`, which is the newest. If you meet `code_execution_20250522` in an old branch, treat it as legacy; it handles Python and nothing else. One exception to remember: on Claude Haiku 4.5 the two newer versions behave like `code_execution_20250825`, because programmatic tool calling and REPL state persistence are unavailable on that model.

```python
tools=[{"type": "code_execution_20260521", "name": "code_execution"}]
```

**Zero data retention.** A `/v1/messages` request that includes the `code_execution` tool is not eligible. Container data is kept for as long as 30 days, so the tool does not fit a workload that requires zero data retention.

**HIPAA.** The status for the same endpoint and tool is "Not eligible".

**A neighbor worth telling apart.** People sometimes confuse the code execution tool with the advisor tool. They solve different problems. Code execution lets Claude compute, run commands and edit files. The advisor tool pairs two models: a faster executor model, and a higher-intelligence advisor model that supplies strategic guidance to it mid-generation.